During long migration sessions, backend developer Fatima runs `/compact` in Claude Code and then pastes her project rules back into the chat, afraid they were wiped.

For the main file, that habit is unnecessary. The project-root `CLAUDE.md`, which holds persistent project instructions, survives compaction: after `/compact`, Claude re-reads it from disk and re-injects it into the session.

Other instruction files come back differently. Rules with `paths:` frontmatter, which apply to matching files, load again on demand. A subdirectory's `CLAUDE.md` and its `.claude/rules/` files do the same. Right after compacting, Fatima's root conventions are present, while the guidance in `migrations/CLAUDE.md` may be absent until that file loads on demand again. Instructions she gave only in conversation are the ones that can disappear.